**One message to Claude for many related questions**

Suppose a student has ten math problems to work through with Claude. Sending them one at a time takes ten messages, while pasting all ten together takes one. Since the number of messages a person can send depends on their Claude plan, the second approach uses the allowance more efficiently. The same holds for any group of related tasks or questions. This technique is known as batching similar requests in one message.